Kenji, a graduate student, is starting a C++ program that attends Zoom calls from Linux. He has an empty build file and does not know what belongs at the top.

The Meeting SDK Linux reference in the partner-built Zoom plugin (anthropics/knowledge-work-plugins) supplies a CMakeLists.txt template, the file that tells cmake how to build the project. Its opening includes these lines:

```cmake
cmake_minimum_required(VERSION 3.16)

project(meetingSDKDemo CXX)
set(CMAKE_CXX_FLAGS "${CMAKE_CXX_FLAGS} -std=c++11 -g -O0")
set(CMAKE_BUILD_TYPE Debug)

find_package(PkgConfig REQUIRED)
find_package(ZLIB REQUIRED)

# GLib (required for main loop)
pkg_check_modules(GLIB REQUIRED glib-2.0)
pkg_check_modules(GIO REQUIRED gio-2.0)
```

The template needs cmake 3.16 at minimum and compiles as a Debug build with `-std=c++11 -g -O0`. PkgConfig and ZLIB are both required. GLib is there because the program's main loop requires it, and GIO is found the same way.